At a hotel chain, staff upload their own instruction bundles so Claude can draft guest letters and shift plans. The developer who supports them wants these uploads checked automatically, and assumes one switch would also cover the bundles behind his booking chatbot.

The bundles are custom Agent Skills, packages of instructions and resources that Claude loads when relevant. Claude Enterprise organizations can turn on Skill content scanning for them, but it applies to custom Skills uploaded in two places: claude.ai and Claude Cowork.

Skills uploaded through the Skills API (the `/v1/skills` endpoints) or through the Claude Console are not scanned. So if the chain is a Claude Enterprise organization, staff uploads in claude.ai can be covered once scanning is on. The chatbot's Skills went in through the Skills API, so he reviews their files himself.